**Placing a schema or example next to an MCP extension**

A maintainer adding a schema, an SDK package or an example to a Model Context Protocol (MCP) `ext-<area>` repository does not have to put it under `specification/experimental/`, `specification/beta/` or `specification/stable/`. Another location in the repository is permitted. The repository can hold several extensions, and material that serves just one of them SHOULD identify that extension. This is the rule for supporting files in SEP-3392, created 2026-09-25.